**How to Assemble a Request to Claude on Vertex AI**

These steps run on your own server, after your web or mobile app has passed along what the user typed.

**1. Pick how the server will talk to Vertex.** Anthropic's SDKs, Google's official Vertex SDKs and plain HTTP requests can all reach Claude on Google Cloud's Vertex AI. A server written in Python, TypeScript, Go or Ruby can use Anthropic's official SDK for that language.

**2. Wrap the user's text.** Put the input, for example "What is quantum computing?", inside a "user" message. Then place that message in a list of messages. The list is what gets sent to the API.

**3. Fill in the four required fields.** Every request must include all of them:

| Field | Purpose |
|---|---|
| Google Cloud credentials | Authorize the request on Google Cloud |
| Model | Names the specific model to use |
| Messages | Holds the list containing the user's input text |
| Max tokens | Limits how many tokens the model can generate |

A token is a small chunk of text, such as a word or part of one, so max tokens puts a ceiling on the length of the reply.

**4. Send the request and read the result.** The output text comes back inside an "assistant" message, the counterpart of the "user" message you sent.

**5. Return the text.** Take the generated text from the "assistant" message and forward it to the client app for display in the chat interface.